**Q: I maintain a wrapper library that lets users pick any Claude model. Can I hard-code one "thinking on" setting for all of them?**

No, the thinking type has to match the model generation. Models that support only extended thinking, meaning Claude 4.5 and earlier, take the `enabled` type with a `budget_tokens` value:

```text
thinking: {"type": "enabled", "budget_tokens": N}
```

Claude 4.7 and later models don't support extended thinking and use adaptive thinking:

```text
thinking: {"type": "adaptive"}
```

A mismatch fails in both directions. The Claude API returns a 400 `invalid_request_error` when `enabled` goes to a Claude 4.7 or later model, and also when `adaptive` goes to a Claude 4.5 or earlier model that supports only extended thinking. Have your wrapper choose the value from the selected model.